The final report from a game studio's build agent is missing log lines from the middle of the build. The agent uses async tools on the Messages API: it answers the slow build call with a `tool_result` whose `status` is `"running"`, then sends progress updates, which are later running results with new output. Its loop sometimes skips an update, and the developer wrote that branch to throw the collected lines away and call the API anyway.

Both halves of that branch are wrong. When a loop skips a progress update, it should hold on to the update's output so the lines aren't lost, and it should send no request. In Anthropic's reference Python loop, extended for progress updates, this decision belongs to `add_results`, the function that adds tool results to `messages`.